**Decision guide: effort and speed settings in Claude Code 2.1.316 and 2.1.317**

Claude Code has effort levels (`xhigh` is one), an `ultrathink` keyword, and a fast mode that speeds up certain models. Subagents and teammates are agents that work alongside the main conversation. Find the situation that matches yours.

*You want subagents to stop inheriting the session's effort level.* Set the environment variable `CLAUDE_CODE_SUBAGENT_EFFORT`, added in 2.1.316. It gives the level that subagents run at when nothing else names one.

*Your subagent or teammate runs on a different model from the main conversation.* Do not expect it to follow the session's effort level. Version 2.1.317 changed these agents to use the effort level saved for their own model, or that model's default.

*You do not want the word `ultrathink` to act as a keyword.* Use `CLAUDE_CODE_DISABLE_ULTRATHINK`, also from 2.1.316, which turns the keyword off.

*You type `ultrathink` in VS Code.* As of 2.1.316, that turn runs at `xhigh` effort and the keyword shows in a rainbow in the chat box, matching the terminal.

*You use fast mode on Opus 4.8.* Plan a move. The 2.1.316 changelog marks it deprecated as of October 30, 2026, and says it will be removed on November 30, 2026. Once it is removed, a fast mode request on Opus 4.8 returns an error, with no fallback to standard Opus 4.8. Anthropic's instruction is to migrate to Opus 5.5 to keep the speedup.